**Are SCIM groups visible through the Compliance API, or only hand-made ones?**

*Our groups come in through SCIM provisioning, so I figured the Compliance API wouldn't see them. Is that right?*

No, both kinds are exposed. The directory endpoints of the Compliance API return groups provisioned through SCIM (System for Cross-domain Identity Management) as well as role-based access control (RBAC) groups, along with their members. Groups are one part of what these endpoints describe about a Claude Enterprise organization. They also cover the linked organizations, the users in each one, and the roles each organization defines. Scopes differ by endpoint: reading group members or users requires `read:compliance_user_data` on your Compliance Access Key, while listing organizations, roles, and the groups themselves uses `read:compliance_org_data`.